An undo button is the last piece of a Python admin panel at a courier firm. After granting the dispatch team a company plugin, the developer plans to remember the record's ID, but the response contains none.

The Plugins API call in the Python SDK takes the target positionally and needs the `write:plugins` scope:

```python
client = anthropic.Anthropic()

setting = client.organization.plugins.installation_settings.update(
    "rbac_group_01F3xQqQzXyWvUtSrQpOnMlK",
    plugin_id="plugin_01Hq3vX8kZcN2mB7pR4tY9wL",
    installation_preference="available",
)
```

It returns a `plugin_installation_setting` object, the record of who can use an organization-owned plugin. Its fields are `plugin_id`, `target` (here `{"type": "rbac_group", "rbac_group_id": ...}`), `installation_preference`, `created_at` and `updated_at`. There is no `id`, because a setting is addressed by `(plugin_id, target)`. The panel should remember that pair.

The client needs an Enterprise Admin API key from a Claude Enterprise organization. Claude Console organizations and organizations with HIPAA readiness enabled do not have this API.